Two developers at a logistics company disagree about the prompt that has Claude sort incoming support tickets by category. Mei prefers her short version, Olu prefers his detailed one, and each has a favorite ticket that proves the point. They also hold a spreadsheet of past tickets that staff labeled by hand.

Prompt evaluation, meaning automated testing that yields objective metrics on a prompt, offers three capabilities that fit their dispute:

- Testing against expected answers: the hand-labeled categories serve as the answers each prompt should produce.
- Comparing different versions of the same prompt: Mei's and Olu's drafts are both scored, and the scores are set side by side.
- Reviewing outputs for errors: they inspect the results to find tickets that were sorted wrongly.

With these results, they can choose a version on data and see where it still needs revision.